**The Cowork option in the message box (legacy setup)**

The **Cowork** option starts a Claude Cowork session from the same message box that starts a chat. These steps are for the legacy setup, meaning accounts where the box shows **Chat** and **Cowork** as separate options:

1. Go to claude.ai/new or open Claude Desktop.
2. Select **Cowork** in the message box.
3. Enter the outcome you want in everyday language.
4. Send the message, which starts the session.

In Cowork, Claude takes the outcome you describe and works through the steps to reach it.